**Check how your agent shrinks context before moving it into a thread**

An agent that compacts its conversation on demand, or that depends on most kinds of context editing, loses those options inside a thread. What remains is a single form of threshold compaction, accepted on three platforms: Claude in Microsoft Foundry, Claude Platform on AWS and the Claude API. These limits apply to message threads, the beta feature that ends resending of the conversation for the life of a thread.